Amazon Bedrock offers Claude Managed Agents memory stores in beta for all models, and it expects the `managed-agents-2026-04-01` beta header on memory store requests. A memory store is persistent agent memory that survives across sessions. The `agent-memory-2026-07-22` header, which the Claude API, Claude Platform on AWS and Claude Models on Google Cloud (Anthropic managed) require for the same requests, is not used on Amazon Bedrock and should not be sent there.